**Can I skip monitoring our key service, since Anthropic emails us about key problems anyway?**

**Answer:** That email covers only one kind of problem. On Claude Platform, Anthropic usually sends it when a workspace's customer-managed key (CMEK) is revoked or disabled. When the key management service holding that key (AWS KMS, Google Cloud KMS, or Azure Key Vault) can't be reached, no one is told.

An outage can also go unnoticed at first, because requests can keep succeeding for up to an hour. After that they fail, and the Messages API returns a 503 error with the code `cmek_key_unreachable`. Since no notification arrives, watch for that code and for the service's availability yourself. CMEK access comes from Enterprise Frontier Safeguards (beta) or Enterprise Data Controls.